A warehouse administrator's database has grown crowded with abandoned tables, and the company's question-to-SQL assistant keeps building queries on stale ones. The assistant uses RAG (Retrieval Augmented Generation): it looks up relevant schema entries and puts only those into Claude's prompt. For growing databases, the Claude Cookbook guide "Text to SQL with Claude" (September 23, 2024) suggests two refinements that rely on usage.

The first is a recent usage filter. The RAG lookup includes only tables that have been queried a certain number of times in a set timeframe, which keeps the focus on fresh, actively maintained data.

The second is query frequency ranking. RAG results are ranked by how often each table is queried in production, so commonly used data takes priority.

Both are directions to explore that the administrator builds into the retrieval step, choosing the query count and the timeframe to suit the warehouse.